PreToolUse and PostToolUse are two Claude Code hook events, meaning lifecycle points at which a configured command runs. PreToolUse fires before a tool call, which makes it the event for blocking dangerous operations. PostToolUse fires after a tool call completes, and it suits auto-formatting and logging. You select either one as the event when you define a hook in settings.json.